An explicit theme toggle has to win whether it selects light or dark, and the HTML pages of Anthropic's small-business plugin get this from how their color tokens (CSS variables) are arranged. The guard `:not([data-theme="light"])` is placed on the `prefers-color-scheme` media query, `:root[data-theme="dark"]` carries a repeat of the same values, and the light theme lives on a bare `:root`. Skills are told to follow this structure exactly on every page. The requirement appears under the heading "Both themes, always" in the plugin's `shared/artifact-style.md`.